A setup-created CA is the certificate authority that a Claude Enterprise MCP tunnel has when you supplied no certificate at deployment. On Helm, such an install sets neither `caSecret` nor `serverCertSecret` in its values. On Docker Compose, its `setup` service has `--register-ca`. The matching procedure is "Replace the CA that setup created". If either of those two Helm values is set, that procedure doesn't apply and you must choose another one.